**Handoff memo to an organization owner: three Claude Tag actions in claude.ai**

*From the platform team, which uses the Claude Tag API (beta, Claude Enterprise organizations only).*

Today any member can invite Claude to a public Slack channel. We want Claude to answer only in channels that we have approved, so we are turning it on in each approved channel and making it off by default. Please wait for our confirmation that the approved channels are on, because switching off the default turns Claude off in channels that are in use.

After we confirm, do these three things once, in this order:

1. If Claude Tag read-only mode is on, turn it off.
2. On the **Slack** page of Claude Tag settings in claude.ai, turn off **Enable Claude Tag in Slack**. This is the organization's default.
3. Turn read-only mode on, which stops people from turning Claude on by hand.

The fourth step, an audit of every channel and workspace, is ours. We can run it through the API after your third action, because read-only mode doesn't block API requests.

Expect these effects when you announce the change:

- Claude goes off in group direct messages.
- Claude might go off in an approved channel that is shared across an Enterprise Grid.
- One-to-one direct messages are outside this procedure.

To limit one-to-one direct messages or a Grid's shared channels, read "Limit Claude Tag to specific channels" in the Claude Tag documentation.